**Q: Why is `user` null on some rows of the Compliance API's remote session list, while other rows have a user with no email?**

Those are two separate cases. In List remote sessions (`GET /v1/compliance/apps/sessions/remote`), `user` is the person who owns the session. It is null when an automated agent owns the session, and the agent is identified by `agent_id`. At most one of `user` and `agent_id` is set, so you will never see both on the same session.

A `user` object with `email_address` null means something else: a person owns the session but is no longer a member of an organization your key may read. The object is still populated for such a former member, only without the email address.